Claude Code's `default` alias resolves differently across cloud providers. It gives Opus 5.6 on Claude Platform on AWS, on Claude Models on Google Cloud (Anthropic managed), and on Google Cloud's Agent Platform. Amazon Bedrock also gets Opus 5.6, except that an earlier Opus applies on Mantle or where your region keeps an older version. Microsoft Foundry is different, defaulting to Sonnet 5.6. On a Claude apps gateway, `default` means the Opus or Sonnet version that the gateway sets.